**Claude Desktop on 3P: where user data is kept**

Claude Desktop on third-party (3P) keeps conversations, settings, and credentials on the user's device. SSH remote sessions add a second location: the remote host also stores the conversations of those sessions, and for most credential kinds it receives the user's inference credential. What happens to data at the inference endpoint is a separate question, and the answer depends on the provider that the deployment uses.